**AWS Marketplace plugin: file tools**

The AWS Marketplace plugin for Claude has three file tools among the 11 tools shown on its Claude marketplace listing:

- `generate_aws_marketplace_file_upload_url`
- `get_aws_marketplace_uploaded_files`
- `delete_aws_marketplace_uploaded_file`

Their names begin with three different verbs: generate, get and delete. The get tool uses the plural `files`, while the delete tool uses the singular `file`.